**Q: I run a small shop and someone told me Anthropic's small-business plugin has a skill called canva-creator. What does it actually do for me?**

It runs a marketing campaign from start to finish once you have an approved content brief. The canva-creator skill belongs to Anthropic's small-business plugin, published in the anthropics/knowledge-work-plugins GitHub repository. Given the brief, it has Claude build the posting calendar, generate Canva designs for your social posts, draft the captions and email copy, and stage the social sends in HubSpot. Canva is used for social posts only, and email is drafted as plain text for you to send yourself. You stay in control throughout, because the skill requires your explicit approval at every step.